**Where's the session setting that turns on incremental text in Claude Managed Agents? I can't find it on the session.**

It isn't a session setting. Live previews, which let you render assistant text while the model is still generating, are requested by each stream connection through the `event_deltas[]` query parameter. In Python:

```python
stream = client.beta.sessions.events.stream(
    session_id=session.id,
    event_deltas=["agent.message"],
)
```

Only this connection receives the deltas, and only while it stays open. Another connection to the same session that omits the parameter gets buffered events without previews. The rule is identical for the session-level stream (`GET /v1/sessions/{id}/events/stream`) and for every thread stream (`GET /v1/sessions/{sid}/threads/{tid}/stream`), so include the parameter each time you open or reopen a connection that needs previews.